Timeline Considerations is one of the parts of a product requirements document (PRD) defined by the write-spec skill in Anthropic's product-management plugin. According to the skill, it covers three topics. The first is hard deadlines, meaning contractual commitments, events and compliance dates. The second is dependencies on other teams' work or releases. The third is suggested phasing, which applies if the feature is too large for one release.